`entryId` and `apiKey` are the two Zoom Contact Center credentials that the Zoom plugin's Contact Center iOS preflight runbook tells developers to confirm. According to the runbook, `entryId` is needed for chat, video and ZVA entry points, while `apiKey` is needed for scheduled callback and campaign/tag use cases. A third check is conditional: if the integration needs in-client app behavior, the Zoom App credentials and required scopes must be verified as well.